After an app update, Samira, who looks after a robotics company's build servers, sees Claude sessions begin on a remote machine before the engineer has sent anything. She wants to know what the server receives at that moment.

This is early start in Claude Desktop on 3P (third-party): a new session can start while the user types the first message. In version 20.3155.0 or later, it also covers Code sessions over SSH and in WSL. The folder must be one that the user already trusts, and for SSH, the host must be one that Claude Desktop is connected to. In earlier versions these sessions start at the first message.

The SSH host then gets the organization's inference credential even if the user never sends the message. Claude begins no turn until the message is sent, and no configuration key turns the early start off.